During a client demo of a Unity architecture walkthrough with Zoom video, everyone gets into the session, but the camera and audio state never changes on screen. Afterwards the agency's developer has to explain the likely cause.

The partner-built Zoom plugin in Anthropic's knowledge-work-plugins repository has a Video SDK Unity runbook whose fast decision tree covers the case: "Media state stuck -> listener binding/order issue or permission/device problem."

She has two branches to follow. The first is in the code: whether the event listeners are bound correctly and in the right order. The runbook's lifecycle registers listeners in step one, together with initializing the SDK client/context, before the token is fetched and the session is joined. The second branch is a permission or device problem, so she checks the demo machine's permissions and devices as well.